**Why would Claude Code's auto mode send an allow-listed shell command to the classifier just because it lists domains?**

An allow rule approves the command, not the hosts it reaches. When a shell command carries per-command allowed domains, auto mode routes it to the classifier (the model that reviews actions in your place) even though your allow rule matches. This is one of the exceptions to the usual behavior, where a matching rule resolves an action immediately.

For a sandboxed command, the classifier judges the named hosts together with the command in one review. Claude Code then checks that command's connections against the approved hosts without calling the classifier again.